A plumbing contractor with several branches checks every report with a calculator. If the branch figures don't add up to the headline number, he wants to know why.

The report-builder skill in Anthropic's Small Business plugin plans for readers like him. Its gotchas file tells Claude to check, before delivering, that grouped rows sum to the total. When they genuinely don't tie, meaning the breakdown and the total disagree, Claude is to state the gap and its cause:

```
Sales by location sums to USD 41,900. Total sales is USD 43,200.
The USD 1,300 gap is unallocated invoices with no location set.
```

The file reasons that an owner who adds the columns and gets a different number stops trusting every report produced after that. It also holds that naming the gap builds more trust than hiding it.